**Q: I assumed Claude Design was only for paid business accounts and that an admin always has to enable it first. Is that right?**

Neither part is quite right. Claude Design is offered on all five of these plans: Free, Pro, Max, Team, and Enterprise.

Whether someone needs to enable it depends on the plan. Team plans have Claude Design on by default. For Enterprise plans, the date it becomes on by default is October 15, 2026, and an owner who wants it earlier than that date can turn it on ahead of time. If you run an Enterprise organization, keep in mind that enabling Claude Design without a design system in place gives your team output that works but looks generic.